**How should I lay out Managed Agents session downloads on disk? Looking for a sensible Go convention.**

One directory per session, with each file named by its file ID. Avoid using `Filename` as the path: the agent or the uploader chose that string, not your program. You can still print `Filename` beside the ID so that people can tell the files apart.

In this snippet for the Anthropic Go SDK, `f` is a file listed for the Claude Managed Agents session and `data` is its downloaded content:

```go
outDir := filepath.Join("session_files", session.ID)
if err := os.MkdirAll(outDir, 0o755); err != nil {
    panic(err)
}

// for each downloaded file:
if err := os.WriteFile(filepath.Join(outDir, f.ID), data, 0o644); err != nil {
    panic(err)
}
fmt.Printf("%s %q\n", f.ID, f.Filename)
```